**Q: A fair amount of our Claude setup lives in our device management tool and network proxy. How do we keep track of those settings alongside everything else in Claude Enterprise?**

Use attestation in the security center, the Organization settings page that compares your Claude settings with Anthropic's recommended configuration. Attestation is meant for security controls that the security center can't check on its own, and settings in a device management tool or network proxy are examples of these.

For such controls, attestation lets you do three things in one place: record the current state of each control, accept risks, and flag issues. The security center also shows who attested and when. Controls confirmed manually are labeled separately from results that Claude checks automatically.